Reviewing a wedding-speech drafting app, a colleague gets nervous: the app's short-lived Anthropic tokens act as a service account with the `admin` role. Could the app invite members or list workspaces?

It depends on the federation rule. Workload Identity Federation mints a token from an identity provider's JWT according to a rule, and two settings combine. The service account's `organization_role`, either `developer` or `admin`, determines which scopes a rule can grant. The rule's `oauth_scope` is a ceiling that the minted token never exceeds. Effective permissions are the intersection of the two.

This app's rule uses `workspace:developer`, so its token gets Claude API access in the rule's workspace only, even with an `admin` account behind it. The scope caps the token below the role. Admin API access would take a rule scoped to `org:admin` that targets an account with `organization_role=admin`.